# Modelling recovery as session state in Python

The Claude API can return a 400 when a replayed `thinking` block fails the prefix check, meaning that the conversation before the block was edited. If a saved session fails on every request, the edit is stored in its history, so the remedy has to be stored too.

```python
def apply_recovery(session, body, betas):
    if session["drop_block"]:  # persisted, survives restarts
        binding = body["thinking"].setdefault("block_binding", {})
        binding["prefix_mismatch_behavior"] = "drop_block"
        betas = betas + ["thinking-binding-controls-2026-08-01"]
    return body, {"anthropic-beta": ",".join(betas)}
```

On the 400, set `session["drop_block"]`, save the session and retry once. Do not send the refused body again. Because the flag is persisted, all later requests carry the beta header and the setting, including after a restart.

The flag is the wrong tool in three cases: the setting cannot be sent, thinking is off, or a secret, personal data or injected text was removed, since `"drop_block"` leaves that thinking in the stored history. There, edit the session itself. Remove the block named in the error along with each later `thinking` and `redacted_thinking` block, and keep them out. A history containing `role: "system"` messages, or two consecutive messages with the same role, needs every such block removed.

Either remedy revives the session, and thinking produced afterwards stays valid provided nothing ahead of it changes again. The original edit still needs finding, or new sessions will hit it.

If this logic lives in a library, proxy or gateway that catches the 400, strips thinking and retries for its caller, it must log that action instead of concealing the error.